**Q: Can we point Claude Desktop at our agency's LLM gateway? Or get an API key so we can route model calls ourselves?**

Neither option is available on Claude for Government. Sending Claude Desktop traffic through an LLM gateway that your agency operates is not supported, and Claude for Government does not hand out API keys for model requests. Model requests from Claude Desktop are proxied through the Claude for Government service to the model endpoint inside the FedRAMP High boundary. If your goal is visibility, the inspection points you do have are your own network proxy and the Claude Desktop OpenTelemetry export to your collector.